**`BetaManagedAgentsBedrockMCPElicitationRequest`**

`BetaManagedAgentsBedrockMCPElicitationRequest` is a type in the beta Managed Agents API on Amazon Bedrock. It represents an MCP elicitation request, which is a request from an MCP (Model Context Protocol) server to the person who created the session. The type has exactly one variant, the URL request.

```
BetaManagedAgentsBedrockMCPElicitationRequest =
  BetaManagedAgentsBedrockMCPElicitationURLRequest
```